Choosing which Claude model answers a request from Ruby is done with the `model` keyword argument of `messages.create`, and its value can be a Ruby constant. The call below selects its model with `CLAUDE_OPUS_5_6`:

```ruby
client = Anthropic::Client.new

client.messages.create(
  model: Anthropic::Model::CLAUDE_OPUS_5_6,
  max_tokens: 1024,
  messages: [{role: "user", content: "Hello, Claude"}]
)
```

The Anthropic SDK for Ruby defines such constants under `Anthropic::Model`.